During a spring cleanup, Amara, who handles operations for a language-tutoring startup, finds an outside-key configuration in the company's Anthropic organization that was set up for an experiment and is no longer wanted. She wants it removed.

Anthropic's beta Organization API removes it with Delete External Key, which deletes an external key config. The request uses the `DELETE` method and the config's ID:

```
DELETE /v1/organizations/external_keys/{external_key_id}
```

The same path serves three purposes depending on the method: `GET` retrieves the config, `POST` partially updates it, and `DELETE` deletes it. Amara can first call `GET /v1/organizations/external_keys/{external_key_id}` to confirm she has the right config, then send the `DELETE` with that same `external_key_id`.